**Allowed hosts**, under **Networking** in an environment's settings, is where you permit a tunneled MCP server for a Claude Managed Agents session. Use it when the Claude Console's Create session dialog box warns that the selected environment blocks MCP servers. Click **Edit environment**, which opens a new browser tab, and add the host from the **Resolves to** line, such as `wiki.abcd1234.tunnel.anthropic.com`. Leave **Allow MCP servers** unchecked, as recommended, click **Save**, and return to the dialog box. MCP tunnels on Claude Platform are in research preview.